Having citations verified against a current database in Anthropic's litigation-legal plugin requires a connected research tool. If none is connected, Claude's instruction is to flag each citation as unverified. Claude Code users make the connection by authorizing when a skill prompts them, and Cowork users go to Settings → Connectors. The advice to do this before the first matter is given by the `cold-start-interview` skill, the setup interview for the plugin in the claude-for-legal GitHub repository.